**SOQL operators and semi/anti-joins**

The operators in Salesforce's SOQL query language include the comparisons `=`, `!=`, `<`, `<=`, `>` and `>=`. `LIKE` works on strings only and uses `%` as a wildcard. `IN (...)` and `NOT IN (...)` test membership, while `INCLUDES` and `EXCLUDES` serve multi-picklist fields. Conditions combine with `AND`, `OR` and `NOT` and are grouped with parentheses. The Salesforce reference in Anthropic's claude-tag-plugins repository gives this pattern for semi- and anti-joins, which filter on the result of an inner query:

```
WHERE AccountId IN (SELECT AccountId FROM Opportunity WHERE ...)
```